**Claude Platform on AWS: who is listed and who is not**

Claude Platform on AWS gives beta support, through the Messages API and the `compact-2026-09-04` header, to background compaction, which prepares a summary while the conversation moves ahead. Its list contains Claude Fable 5.2, 5.1 and 5; Claude Opus 5.6, 5.5, 5, 4.8, 4.7 and 4.6; Claude Sonnet 5.6, 5.5, 5 and 4.6; and Claude Haiku 5.5. The Claude Mythos family has no entry at all.